**The Zoom Meeting SDK React Native wrapper as a command-based API**

The Zoom Meeting SDK React Native wrapper currently behaves as a command-based API with limited cross-platform event exposure, according to the native bridge notes in the Zoom plugin. That plugin is a partner-built Claude plugin in the anthropics/knowledge-work-plugins GitHub repository. From this behavior the notes draw a practical instruction for developers: "Build app-level state handling around command results and native UI transitions." The commands include `joinMeeting` and `startMeeting`.